Rapid integration, without giving up reliable infrastructure or consistent performance at scale, is the outcome that an Anthropic case study links to Anthropic's clear API specifications and the modern architecture of its SDK, or software development kit. The integration process is described there as smooth. The customer in question was CodeRabbit, which was adding Claude's capabilities to its AI-powered code review product.